**`mute`, `muteAll`, `stopIncomingAudio` and `mirrorVideo` (Zoom Meeting SDK Web Client View)**

`ZoomMtg.mute` mutes or unmutes one user, identified by `userId`, in the Zoom Meeting SDK Web Client View, where `ZoomMtg` is the global API singleton. `ZoomMtg.muteAll` does the same for everyone through its `muteAll` flag. `ZoomMtg.stopIncomingAudio` stops incoming audio when given `stop: true`, and `ZoomMtg.mirrorVideo` mirrors video when given `mirror: true`.

```javascript
ZoomMtg.mute({ userId, mute: true });
ZoomMtg.muteAll({ muteAll: true });
ZoomMtg.stopIncomingAudio({ stop: true });
ZoomMtg.mirrorVideo({ mirror: true });
```